**One good signature on a checkpoint is enough, right? And how do I tell which signature line belongs to which key?**

It depends on the checkpoint's age. In Anthropic's Access Transparency log (beta), a checkpoint is the signed statement covering all entries. A freshly fetched one needs a valid signature from every required key, meaning the keys the Published key fingerprints table lists as signing on the fetch date, after the algorithm, ML-DSA-65 date and rotation adjustments. One valid signature suffices only for a checkpoint you saved earlier, and it must come from a key that was signing at the time you saved it.

To match lines on a new checkpoint, look for the signature line named for your origin (`axt.anthropic.com/<your organization UUID>`) whose first 4 decoded bytes equal the key's `key_hash`. Verify the bytes after those with that key's `public_key`.